"We answer in 15 minutes" turns into a commitment once it appears in an ad, and the business owner will be held to it. "Best in the county" has a different problem: it invites a challenge and comes across as noise. These two examples illustrate rules in the ad-manager skill of Anthropic's Small Business plugin, which bars response times the owner cannot meet and steers away from superlatives the owner cannot back up.